`disableRemoteControl` is a key in Claude Code settings files that blocks Remote Control, the feature connecting claude.ai/code or the Claude mobile app to a local session. When the error "Remote Control is disabled by your organization's policy" mentions this key, remove it from your settings files. If it lives in managed settings, ask your administrator instead. Changing your sign-in won't help, and neither will changing the organization's Remote Control toggle.